# The error hierarchy of the Anthropic TypeScript SDK

Errors thrown by the Anthropic TypeScript SDK (`@anthropic-ai/sdk`) form a class tree, and the position of a class in that tree decides which checks catch it.

Above `APIError` sits its parent class, `AnthropicError`. The SDK throws a plain `AnthropicError` when the fault lies in the SDK's own handling, for example when it declines to send a long non-streaming request. Because a parent is not an instance of its child, testing for `APIError` misses such an error.

`Anthropic.APIError` covers communication with the Claude API. One of its subclasses is thrown whenever the connection fails or the API replies with a 4xx or 5xx status. The `status` property holds the response status and `headers` holds the response headers, which makes `err.headers?.get("retry-after")` a safe way to read one. Without a response, neither property has a value: both are `undefined`.

Timeouts belong to the connection branch. An attempt that runs past the `timeout` option is retried, twice by default, and only when the final attempt also runs out does the SDK throw `APIConnectionTimeoutError`. That class extends `APIConnectionError`.

`APIUserAbortError` is the odd member. It results from your own cancellation: either an `AbortSignal` passed as the `signal` request option fired, or `abort()` was called on a stream from `client.messages.stream()`. No connection failed and no error response came back, yet an `APIError` check matches it.

| Class | Cause | Caught by an `APIError` check |
|---|---|---|
| `APIError` subclasses | Failed connection, 4xx or 5xx | Yes |
| `APIUserAbortError` | Your abort | Yes |
| Plain `AnthropicError` | SDK failure | No |